**Q: A colleague keeps saying "function calling" and the Claude folks say "tool use." Are these two separate features I need to learn?**

They are one feature under two names. On Claude Platform, tool use (also called function calling) connects Claude to external tools and APIs. The functions can come from two places: you define them yourself, or you pick ones that Anthropic provides.

Claude weighs the user's request against each tool's description and decides when a call is warranted. What it returns is a structured call, and that call still has to be run. For client tools, your application runs it. For server tools, such as web search, Anthropic runs it. So whichever term a teammate uses, the mechanism in the Claude API is the same.